**Was a copy of a member's plugin saved?**

A copywriter at a marketing firm built her own Claude plugin around her style notes and is about to rework it heavily. Her admin, Bilal, wants to check whether a copy of an earlier version was ever downloaded.

The matching activity in the Compliance API is `claude_plugin_archive_accessed`. It records that a version archive of a member-owned plugin was downloaded, an archive that contains that member's own files.

```http
GET /v1/compliance/activities?activity_types[]=claude_plugin_archive_accessed
```

A similarly named type serves another purpose. `claude_plugin_downloaded` concerns the archive of the version a member was served, downloaded to install or update the plugin in one of that member's Claude apps. Bilal's question is about the archive of a member-owned plugin, so `claude_plugin_archive_accessed` is the filter that fits.